A professor has written interview questions for her clinic's tenant cases but never got around to the debt cases, and she wonders what students will ask in each. Step 2 of the `/legal-clinic:client-intake` workflow in Anthropic's legal-clinic plugin (anthropics/claude-for-legal) settles it. Each practice area asks different questions, so the skill tells Claude to use the clinic's own template for that area, taken from `~/.claude/plugins/config/claude-for-legal/legal-clinic/CLAUDE.md`.

Only if none is provided does the intake fall back on the skill's default question lists, which cover immigration, housing, family and consumer matters. With her template in that file, tenant interviews follow her questions, while debt interviews use the consumer defaults. Every default list ends with timeline urgency, such as court dates, scheduled hearings or answer deadlines.